# Design note: accepting Claude Tag identity tokens at an authorization server

**Context.** Our authorization server is connected through Claude Tag's Federated agent access. It receives a signed identity token (a JWT) in a token exchange and returns one of its own credentials.

**Audience.** The `aud` value depends on how the server was connected. If an issuer identifier was entered, which is an HTTPS URL on the token endpoint's host, `aud` holds it as entered, for example `https://auth.example.com`. If that field was left empty, `aud` is the token endpoint URL exactly as registered, for example `https://auth.example.com/oauth2/token`. We entered an issuer identifier, so we expect the first form. We configure it through the JWT library's audience option and avoid comparing raw text, because the claim is a one-element JSON array that some libraries display as a plain string. Passing this check shows that the token was meant for us. It does not show which organization sent it, so an identity check follows.

**Identity.** An authorization server, like a gateway, can read all claims, so we authorize on `tenant` and `agent_id` without parsing `sub`. They repeat the subject's `org/` and `agent/` segments. The configured `tenant` must be our Claude organization ID, which starts with `org_`, and not our identity provider's tenant ID. This logic can't be copied unchanged to the clouds: AWS trust policies match only `sub` and `aud`, and Google Cloud attribute conditions read `sub` or `tenant`.

**Informational data.** `profile_id`, which starts with `capp_`, is the ID of the connection's bundle and is informational, so our policy doesn't use it.

**Unrecognized claims.** The parser tolerates extra fields. Anthropic may include internal audit claims now and may add claims later. We ignore anything outside the published claim list, grant nothing on its basis, and don't assume that it will be present.